No code is needed for a law firm to teach Claude a simple workflow: a basic skill is written in Markdown. Executable scripts can be included when something more advanced is required. Whichever kind a firm builds, it can upload the result through the API, Claude Code or Claude.ai settings. For creating PDF, Word, Excel and PowerPoint files, Anthropic already offers pre-built skills, as its guide to Claude for the legal industry notes.